The **Welcome** step opens the Claude for Government tenant setup wizard. It is a read-only summary of what Anthropic has already set up for the tenant, so nothing is edited there. The tenant administrator should check the details it shows. If something looks wrong, such as a misspelled tenant name, the administrator should contact Anthropic before going further, because the tenant name cannot be changed from the portal.